Six steps cover the implementation of any Zoom Windows Meeting SDK feature, according to the Zoom plugin in anthropics/knowledge-work-plugins. Step one locates the header file and step two picks out its interfaces. Step three writes the event listener, the class that receives callbacks. Step four obtains the controller, the object carrying the feature's methods. Step five registers the listener and puts the controller to use, and step six is incremental testing. The plugin's architecture guide calls this sequence its "Universal Recipe".